Sixty seconds is the point at which a running computation is treated as probably unbounded. Past that mark, the instruction is to kill the job and switch to symbolic work, and any enumeration of small cases stops at n≤10. Both thresholds keep local Bash/Python checks targeted rather than exploratory. They come from the math-olympiad skill in anthropics/claude-plugins-official, where they govern the agent known as deep mode.